A front-end developer at a news site is staring at a chart showing that one function eats most of the page's load time. The chart names the culprit, yet she still has no idea what is wrong with the code.

Anthropic's article "Optimize code performance quickly," published October 6, 2025, describes this as a limit of traditional profiling. Tools such as Chrome DevTools, New Relic, or Datadog let developers examine flame graphs and CPU hotspots, the places where processing time concentrates. According to Anthropic, they show where time is spent without explaining why the code is inefficient, which leaves data pointing to slow functions with no clear optimization path. The step the article suggests is to paste the suspicious function into Claude.ai, Claude's web interface, and ask for an explanation of what is happening.